**We have a dashboard that reads `sessions/{id}/sandbox` and `environments/{id}/sandbox_options` under `/cma-server/`. We're on self-hosted Claude Managed Agents 0.17.0, heading to 0.20.0. Should I ship the new header now?**

Not yet. On 0.17.0 or earlier, add it after the upgrade. Version 0.20.0 made `self-hosted-2026-12-01` an additional required beta for four reads under `/cma-server/`:

* `sessions/{id}/sandbox`
* `sessions/{id}/egress`
* `environments/{id}/sandbox_options`
* `admin/model_requests/{message_id}`

Both of your dashboard's routes are on that list, and each returns a `400` error on 0.20.0 without the beta. When you make the change, add the value to the `anthropic-beta` header of each request to these routes. Keep it out of your client's defaults.